The escape-room company's seasonal hint agent is finished, and its developer wants to know what disappears when he tears down the stack: the clue notes the agent remembered, its environment and its stored credentials.

For these Claude Managed Agents resources, the Anthropic Terraform provider's `terraform destroy` deletes rather than archives:

- `anthropic_beta_memory`: deletes the document.
- `anthropic_beta_memory_store`: deletes the store, unless it's archived.
- `anthropic_beta_environment`: deletes the environment.
- `anthropic_beta_vault`: deletes the vault.
- `anthropic_beta_vault_credential`: deletes the credential.

Each of these types calls a beta API. The memory store is the one with an exception: a store that has been archived isn't deleted by destroy. Any clue notes he wants for next season are worth copying first. Some resources also have deletion protection, on by default, and while it's on, `terraform destroy` stops with an error instead.